"Can't we just get into Claude with the same work login we use for everything else?" The question came from a paralegal, and it landed on the desk of Hannah, the office manager who looks after software for a small law practice.

What the paralegal describes is single sign-on, abbreviated SSO, and it can be set up for a team. Anthropic describes how in the Claude Help Center article "Set up single sign-on (SSO)". Hannah finds it inside the collection "Identity management (SSO, JIT, SCIM)", which is about configuring single sign-on, provisioning, and directory sync for a team. The same collection has a separate article to read beforehand, "Important considerations before enabling single sign-on (SSO) and JIT/SCIM provisioning", so Hannah goes through that one first and then follows the setup article to configure SSO for the practice.